**Protected git, shell and config files in Claude Code**

Protected files are individual files whose writes follow a dedicated rule in each Claude Code permission mode: prompted in `default` and `acceptEdits`, routed to the classifier in `auto`, denied in `dontAsk`, and allowed in `bypassPermissions`. They include:

* Git: `.gitconfig`, `.gitmodules`
* Shell: `.bashrc`, `.bash_profile`, `.bash_login`, `.bash_aliases`, `.bash_logout`, `.zshrc`, `.zprofile`, `.zshenv`, `.zlogin`, `.zlogout`, `.profile`, `.envrc`
* Other: `.mcp.json`, `.claude.json`, `.devcontainer.json`